**Anatomy of the quiet-agent reminder example**

"Reminding a quiet agent to send progress updates" is an example for Claude Platform built from a counter and a message. The counter tracks tool-calling steps in which Claude stayed silent. The message is a turn-scoped system message asking Claude for an update. It addresses a known tendency of models that support progress updates (beta), such as Claude Mythos 5.1 and Claude Opus 5.6: the short notes they write between tool calls grow less frequent at higher effort and in long tool-call chains.